**Q: New to connector sign-up. How does my server tell which option the user clicked in Claude's dialog, and why do mine act identically?**

The parameter involved is `idp_hint`, which Claude adds to your authorization URL as `idp_hint=claude`. When **Continue with Claude** and **Use a different login** behave alike, check these in order:

1. The browser is logged in to your product, so your server might skip to its permission screen for both options. Log out and retry.
2. Your authorization URL carries its own `idp_hint` value, in which case Claude doesn't add `idp_hint=claude`. Tell Anthropic support about your value.
3. Your server isn't reading the parameter. Review the code that handles `idp_hint`.

Signing in with Claude is in beta, so parameters can change.